A real estate assistant keeps a sticky note listing the websites where she has told Claude in Chrome it may act without asking each time. The note is out of date, and one listing portal on it is no longer in use.

The extension keeps this record itself, on its Permissions page. She opens it by clicking the Claude extension icon, then the three dots in the upper right corner of the side panel, then "Extension settings." The page lets her do three things:

- Review which sites have "always allow" status under **Your approved sites**
- Revoke permissions for specific websites
- See her permission history

She can compare the list with her note and revoke the old portal's permission. Claude in Chrome is part of the paid plans: Pro, Max, Ultra, Team and Enterprise.